**Keeping Claude working while a slow tool runs**

Some tools need a while to produce their output, and an application may not want Claude's progress held up in the meantime. The Messages API lets the application respond to such a call immediately and deliver the actual result later, once the tool has finished, with Claude continuing its task in between. This way of handling slow calls is named async tools.